**Inference provider access policies and Claude Desktop**

The inference provider's access policies are a control available to an organization that runs Claude Desktop on its own provider. In those policies, administrators set who can send model requests to the provider. The rule holds whichever app or configuration a request comes from, so it continues to apply when a Claude Desktop user stops using the organization's Enterprise Admin Console settings, for example by signing out or deleting the app data.